To recover automatically from a tripped Inference hooks circuit breaker, the mechanism that suspends enforcement after sustained failures, a Claude Enterprise organization's AI security server has to answer a probe normally, even if it otherwise handles just files. Probes start 3 minutes after the trip and arrive no more than roughly once a minute. Allow and deny both count as success and bring enforcement back; a webhook failure such as a timeout means further probes with the breaker still tripped. The probe is the signed, content-free **Test connection** prompt, marked by `source.application` equal to `config-test`.